**What can be changed on a federation issuer**

Six aspects of a federation issuer, the Claude API's record of a trusted external OIDC identity provider, are editable. Replay protection is set with `check_jti`, the `iss` value to match with `issuer_url`, and the signing key configuration with `jwks`. Paused key polling is resumed through `jwks_polling_disabled`, the longest allowed assertion lifetime is `max_jwt_lifetime_seconds`, and the slug is `name`. A request may omit any of them, and all six are nullable. Sending the `anthropic-version` header is not mandatory either. These are the body parameters of the Update Federation Issuer endpoint.